# Choosing `otlpProtocol` for Claude Desktop on 3P

The `otlpProtocol` key sets the transport that Claude Desktop on third-party (3P) uses to send telemetry to your OpenTelemetry collector. It takes `http/protobuf`, `http/json`, or `grpc`, and `http/protobuf` is the default. The export's streams don't all follow the key in the same way:

| Stream | Transport used |
| - | - |
| Code sessions | The configured value, `grpc` included |
| Claude tab sessions | The configured value, but `grpc` becomes `http/protobuf` in the cases below |
| The app's own events (`claude-desktop`) | `http/json` in every configuration |

With `grpc` configured, sessions in the Claude tab switch to `http/protobuf` on Windows. On other platforms they switch whenever the Claude Code engine has been given an HTTP proxy, whether it comes from the operating system's proxy settings, from a pinned proxy, or from `HTTPS_PROXY`/`HTTP_PROXY` in a Claude Code settings file.

**If you want all three streams in one collector**, use `http/protobuf` and give `otlpEndpoint` the address of the OTLP/HTTP receiver, which conventionally listens on port 4318:

```json
{
  "otlpEndpoint": "https://otel-collector.example.com:4318",
  "otlpProtocol": "http/protobuf"
}
```

The receiver has to handle both the protobuf and JSON encodings, which an OpenTelemetry Collector does by default.

**If you are considering `grpc`**, work out first which streams you would lose. A substitution swaps the protocol and leaves the address untouched. When `otlpEndpoint` names an OTLP/gRPC receiver, conventionally on port 4317, every stream that goes out over HTTP fails to arrive. That always covers the `claude-desktop` events, and it covers Claude tab sessions on Windows devices and on devices where the engine has an HTTP proxy.